Before asking her company for a monitoring backend, a developer named Mei wants to see what Claude Code's usage metrics look like. She has no collector running and doesn't want to wait a minute between updates while she experiments.

Claude Code's console exporter handles this kind of debugging. She sets three environment variables before running `claude`:

```bash
export CLAUDE_CODE_ENABLE_TELEMETRY=1
export OTEL_METRICS_EXPORTER=console
export OTEL_METRIC_EXPORT_INTERVAL=1000
```

The first line turns telemetry on, and the second selects `console` as the metrics exporter. The third sets the export interval in milliseconds, so `1000` means one second, compared with the default of 60000 ms. A reduced interval is meant for debugging, and Mei should reset it for production use.